Some of a project's premises can shift midway because methods get better. Gene editing working in the chosen system is one; others are isolating a particular cell type, getting high-quality sequencing data, having an assay with enough throughput, and telling signal from noise computationally. All of them ask whether the technology is up to the task. In the Bio-Research plugin from Anthropic, the Risk Assessment and Assumption Analysis skill files these under Type B, assumptions about technical capability.